**My HTTP library asks what format the request body is in. What do I choose when sending a message to the Claude API?**

Choose JSON. A raw HTTP request to the Claude API has to carry the header `Content-Type: application/json`, which declares that the body is JSON. It is a required header, so if your library lets you set headers directly, set it along with `x-api-key` (your API key) and `anthropic-version: 2026-10-21` (the API version).

The body itself is a JSON object such as this request for Claude Opus 5.6:

```json
{
  "model": "claude-opus-5-6",
  "max_tokens": 16000,
  "messages": [
    {"role": "user", "content": "What is the capital of France?"}
  ]
}
```

In cURL, the equivalent flag is `-H "Content-Type: application/json"`.